An engineering manager at a legal software company has to plan next quarter for a small team, and most of last quarter went to security, state management and permissions for the team's AI agent. She wants to know what her engineers would work on if a managed service carried that load.

Anthropic's Applied AI team reports what it sees among teams building on Claude Managed Agents, Anthropic's suite of composable APIs for building and deploying production-grade agents. The suite pairs a tuned agent harness, the loop that runs tools and feeds results back to the model, with production infrastructure. According to the Applied AI team, the time these teams once spent on that infrastructure now goes to what differentiates their agents. It names two kinds of work: managing context and tailoring the experience to users. Those are the items the manager would expect to fill her plan.